**Can I charge customers from the summed `estimated_tokens`?**

I've been adding up `estimated_tokens` from `thinking_delta` events in the beta Claude Messages API and planned to use the total for cost tracking. It's a token count from the API, so it should be exact, right?

**Answer:** It isn't exact, and that is by design. The `estimated_tokens` field, which comes with the `thinking-token-count-2026-05-13` beta, is a deliberately lossy display hint and not a billable count. Every value is a non-negative multiple of a fixed quantum, and the cadence at which counts are sent is rate-limited.

The sum suits a progress indicator while thinking text is withheld. For cost tracking, read `usage.output_tokens`, which remains authoritative. In a stream, the `message_delta` event reports `usage.output_tokens` as a cumulative number.